**`client.messages.batches.create` in the Anthropic Python SDK**

`client.messages.batches.create` submits a job to the Claude API's Batch API, which processes a set of requests asynchronously. Its `requests` argument is a list of dictionaries. Each entry has a `custom_id` that identifies the request and a `params` object holding the same parameters as a normal `client.messages.create` call. In this example, `MODEL` holds a Claude model name.

```python
import anthropic

client = anthropic.Anthropic()

batch = client.messages.batches.create(
    requests=[
        {
            "custom_id": "CLM-001",
            "params": {
                "model": MODEL,
                "max_tokens": 1024,
                "system": "You triage insurance claims.",
                "messages": [{"role": "user", "content": "Claim CLM-001: intersection collision."}],
            },
        }
    ]
)
```